A `tool_addition` that reuses an existing tool name has three possible outcomes in the Claude API's `inline-tools-2026-09-15` beta, where the block carries a full tool definition in an appended `role: "system"` message. If the definition differs from the current one, it replaces the tool from that message onward. If the definition is identical, nothing changes, so resending it on a retry is safe. If the name is reused for a different type of tool, the API returns a 400.